Recognizing a fluent application comes down to checking for one file at the project root. The now-sdk skill, part of the ServiceNow SDK plugin listed in the Claude marketplace, states this test in its description, where edits requested within a fluent application are one of the reasons to use the skill. The identifying file is named as follows:

```
now.config.json
```